Developers who want fallback for refused Claude API requests handled at the SDK level use middleware for it. Because that middleware differs by language, its names and options should be looked up for the specific SDK in use, along with the retry rules it follows. Claude Platform calls this approach client-side fallback, as distinct from server-side fallback through the `fallbacks` request field.